A school librarian helping an eighth-grade teacher has picked two items for a lesson: a government report and a political cartoon. She asks which of them will be printed for students. Anthropic's `k12-lesson-plan-creation` skill, included with Claude for Teachers, handles the two differently in its social studies mapping for `lesson.json`. Each reproduced source gets its own key, `shared.source_a` or `shared.source_b`, holding a `source_card` block with title, author, date, origin and excerpt. When the text is pre-1929 or a government text, Claude is to reproduce a public-domain excerpt sized to the analysis, so the report qualifies. An image, political cartoon, photograph or copyrighted text cannot be reproduced. Such an item is named in the lesson plan with its title, citation and where to find it, and it is not represented on the student page. The cartoon falls in that group.